To control what a linked Claude API product bills to their Claude Platform organization, customers can give each product its own monthly spend limit. Anthropic notes that such a limit isn't exact, and progress toward it is measured at list prices. Unlinking is also open to the customer at any time. Both options are part of linked billing, in beta since November 17, 2026.